**My Claude Code plugin hook won't start because it "references ${user_config.*} in a shell-form command." I haven't even set a value for that option yet, so surely there's nothing dangerous to block?**

Whether a value exists makes no difference. Claude Code inspects the command template itself, so the error shows up before anyone has configured the option.

`${user_config.KEY}` is a reference to a plugin option. If its value were pasted into a string that a shell then parses, a value containing `$(...)`, backticks, or `;` would execute as code. To prevent that, Claude Code (v2.1.207 and later) declines to start the component rather than substitute the value. The rule covers three kinds of plugin command: hooks, monitors, and an MCP server's `headersHelper`. A hook command like this one triggers it:

```text
./scripts/notify.sh ${user_config.webhook_url}
```